# The Forms of a Claude Response

Claude is the AI assistant that Anthropic makes. It reads documents, drafts and edits text, works across a person's tools and helps reason through hard problems. Requests are written in plain language, and a first attempt need not be perfect: when an answer misses, the user says so and Claude adjusts.

A reply is not always a paragraph. Claude picks the form that the task calls for, and five forms are worth knowing.

**Plain text** is the default: a useful answer written in the chat.

**Inline visuals** are diagrams, charts and interactive explainers drawn inside the response, next to the words. Phrases such as "show me how this works" or "chart this data" bring them out.

**Artifacts** are the work product itself. An artifact is made during the conversation and opens beside the chat. Several kinds come with their own editors. Whatever falls outside those kinds becomes an interactive artifact, for instance a planner, a calculator or a small tool that Claude builds for use on the spot.

**Files** are for cases where the format matters, such as a spreadsheet for Excel, and can be downloaded.

**Cards** are ready-made answers to everyday requests. The weather, places on a map, a draft to send from email and a recipe with a step-by-step cooking mode all arrive as cards. Apps that the user has connected can supply cards of their own.

The practical rule is to ask for the thing actually needed. Someone who wants to understand a trend asks for a chart, and someone who wants a loan calculator asks Claude to build one. A user who suspects that a request is unclear can ask Claude to pose questions before starting, and can attach documents to give it more to go on.